Every listing in a used-bicycle marketplace comes back from Claude with a blank `specs` field. The request raises no error, so the developer first suspects the prompt. His schema describes `specs` like this:

```json
{ "type": "object", "properties": {}, "additionalProperties": false }
```

The schema is the cause. With structured outputs, the Claude API feature that constrains a response to a JSON schema, an object whose `properties` is empty or missing is accepted, but `{}` is the only value Claude can produce for it. Claude is limited to listed keys because `additionalProperties` must be `false`, and this object lists none.

He fixes it by naming the keys he needs under `properties`, such as `frame_size` and `wheel_size`. Had the keys been unknown in advance, the alternative would be an array whose items each carry a `key` and a `value`.